Get Federation Rule, a beta Claude API endpoint, can be called with curl to retrieve one federation rule by its `fdrl_...` ID:

```bash
curl https://api.anthropic.com/v1/organizations/federation_rules/$FEDERATION_RULE_ID \
    -H 'anthropic-version: 2026-10-21' \
    -H "Authorization: Bearer $ANTHROPIC_API_KEY"
```

`$FEDERATION_RULE_ID` holds the rule's ID. Despite the variable name `$ANTHROPIC_API_KEY`, the bearer value must be an OAuth access token with the `org:admin` scope. An Admin API key placed there is not accepted.